How recent is the knowledge that a developer can count on from Claude Fable 5? It is at its most extensive and reliable through January 2026, and Anthropic's term for that date is the reliable knowledge cutoff. An event from March 2026 falls after it, even though the model was released later, on June 9, 2026. January 2026 is also the training data cutoff for Claude Fable 5, so the two dates for this legacy Claude Platform model are the same month.